**Why delegated work stopped holding up the desktop chat**

Lars, a freelance web developer, switches between the Claude Code terminal and the desktop app. He used to notice that in the desktop app, work handed to a helper agent sometimes ran in the background and sometimes did not, while the terminal was consistent.

Claude Code 2.1.302, released October 16, 2026, removed that difference. The desktop app and VS Code began to always run the main conversation's subagents, the helper agents Claude delegates to, in the background, as the terminal does. Before that, Claude chose.

The same change covered the next level down. When a subagent makes its own Agent calls in `claude -p`, the Agent SDK, the desktop app or VS Code, those calls began running in the foreground by default. Lars configures nothing; he only needs 2.1.302, which `claude --version` confirms.